A fund name given in a question can be ambiguous, and the user needs a way to say which fund and which share class is meant. Returning candidates for the user to choose from before going further is how one connector deals with this case. That behavior is described in the Claude marketplace listing for Franklin Templeton Funds and Insights, the plugin that offers public Franklin Templeton fund information.